**How to update Admin API role and group code for Claude API version `2026-10-21`**

Version `2026-10-21` of the Claude API changes field names in Admin API responses about RBAC (role-based access control) and API keys. Any script that reads the old names needs these edits when it adopts the new version.

1. **Groups.** An RBAC group no longer returns `roles`. Read `role_ids`.
2. **Roles.** An RBAC role no longer returns `name`. Read `display_name`.
3. **Group members.** A member record no longer returns `group_id`. Read `rbac_group_id`. The response to removing a member from a group changes in the same way, so update the removal handler as well as the listing code.
4. **API keys.** A key no longer returns `workspace_id`. Read `scope.workspace_id`, which is nested inside the `scope` object.

In Python, with each variable holding a parsed JSON object from the Admin API, the new reads look like this:

```python
role_ids = group["role_ids"]                    # was group["roles"]
label = role["display_name"]                    # was role["name"]
member_group = member["rbac_group_id"]          # was member["group_id"]
workspace = key["scope"].get("workspace_id")    # was key["workspace_id"]
```

The last line uses `.get` for a reason. `scope.workspace_id` holds the ID of the workspace that a key belongs to, and that includes the default workspace. A key scoped to the whole organization has no `scope.workspace_id` at all, so indexing it directly would raise a `KeyError` for such keys. A key in the default workspace does have an ID in that field, and the script should treat it like any other workspace key.